The settings file for a design agency's website-migration agent runs to several screens. Its developer listed every GitHub tool one by one as allowed, all for the sake of leaving out the one that wipes a repository.

A much shorter form exists in the MCP connector, the beta Claude Managed Agents feature for Model Context Protocol (MCP) servers. Since every tool that a server exposes is enabled by default, the developer can omit `default_config` and turn off the single unwanted tool in `configs`:

```json
{
  "type": "mcp_toolset",
  "mcp_server_name": "github",
  "configs": [{ "name": "delete_repository", "enabled": false }]
}
```

`delete_repository` is disabled and the rest remain enabled. The long list belongs to the opposite pattern, `default_config.enabled` set to `false`, which is the one to choose when tools added by the server operator should stay off until reviewed.